A response from `claude-haiku-5-5` to a moderation request may begin with a thinking block, so the ALLOW or BLOCK label is not necessarily in the first item of `response.content`. Python code that uses the `anthropic` SDK handles this by selecting blocks on their `type`:

```python
"".join(block.text for block in response.content if block.type == "text").strip()
```

Only text blocks contribute to the resulting string. This expression is what the `moderate_text` function returns in "Building a moderation filter with Claude", the Claude Cookbook recipe of March 3, 2024.